**Somebody mentioned a Claude cookbook about response speed, but I didn't catch the name. What's it called, and where does it live?**

Its title is "Latency optimization on the Claude API", and it is a published cookbook on the Claude Platform site. The address is:

https://platform.claude.com/cookbook/latency-optimization-latency-optimization

The phrase `latency-optimization` really does appear twice in the path, so copy the URL whole. Latency optimization here means cutting the time per completed task. Use the cookbook as a reference, and test whatever you adopt on your own workload: a change counts as a win only once your project's eval shows that quality held and a measurement shows that the wait fell.